**Connecting Claude to Litmus Edge industrial devices**

Someone who operates Litmus Edge industrial devices and wants Claude to work with them can find a plugin for that purpose on the Claude marketplace. The link between Claude and the devices is made through the user's own Litmus MCP Server, so that server has to be running on the user's network. The plugin that makes this connection is named Litmus MCP, and its page, which carries an "Add to Claude" button, is claude.com/marketplace/plugins/litmus-mcp.